**Design note: resumable exports across Compliance API endpoints**

An exporter for Anthropic's Compliance API may be interrupted by brief failures or by long pauses. The two cases call for different handling.

**Brief failures.** A cursor or page token taken from a page that was returned successfully stays valid. When a request fails with a 5xx status, a timeout, or a network error, the position does not move, so the exporter resends the identical request. It adopts the next cursor only once the page that cursor points past has been stored.

**Checkpoints.** Saved cursors and tokens are kept as unmodified strings. The exporter never decodes them, because their format is unstable and parsing logic will fail with no warning. For the Activity Feed backfill, which moves into older activities, the job begins from the saved cursor or leaves out `after_id` to start from the beginning. It repeats `after_id=<last_id>` until `has_more` is `false`, and writes the final `last_id` only after all covered pages are stored.

**Long pauses on local sessions.** A walk is one pass through an endpoint's pages, and local session walks are time-sensitive. On the local session messages endpoint, `page` tokens expire 24 hours after the walk's first page. The exporter must finish or resume inside that window, or else restart with no `page` parameter. The local session list behaves differently: an older token is still accepted, but it is re-evaluated against the current retention boundary and can skip sessions. List walks should likewise be scheduled to complete within 24 hours.

**Completion.** Local and remote session endpoints return `next_page` and no `has_more`, so the exporter marks those walks finished when `next_page` is `null`.